The fallback chain in rule R3 of Anthropic's `k12-lesson-differentiation` math reference is how Claude identifies the prerequisite behind a teacher's standard, after determining which framework that standard belongs to. It has three steps, and Claude stops at the first that yields a result. Step one is a lookup in the Learning Commons Knowledge Graph. Step two is a partial match, using the closest Common Core (CCSS) prerequisite as a proxy. Step three, used if no CCSS analog exists, describes the prerequisite as a concept in plain language.